# Worked example: one pull request with Claude Code 2.1.273

A developer running Claude Code 2.1.273 takes a change from build to review and meets five features of that release.

She starts her session so that it can be reached from the Claude app:

```bash
claude --remote-control
```

Typing `/remote-control` would qualify the session in the same way. Later she forks it from the Claude app, an ability added in 2.1.273. The fork runs as a background session on her own computer.

In the original session, a build command comes up:

```bash
time -p make build
```

She gets a permission prompt. A change in 2.1.268 had checked Read and Edit deny rules on Bash lines the permission checker can't analyze, such as `eval` and `env -C`, and commands like this one were denied. Version 2.1.273 reverted that change, so the prompt returned.

Midway through, one of her MCP servers disconnects and automatic reconnection gives up. A notification directs her to `/mcp`. Had the server's sign-in expired instead, the error would have told her to re-authenticate there.

She then runs `/autofix-pr`. The `gh pr view` call fails on a rate limit, and she sees gh's own error, as she would for a sign-in or SAML failure. On a later attempt GitHub webhook delivery can't be set up, and the command gives the reason: no linked GitHub account.

Finally, Code Review posts its findings. One suggested fix alters behavior that other code depends on, so it states what the fix must keep working. A comment that points to a second affected location describes that location's issue in a full sentence.